Storing a second token for `https://mcp.linear.app/mcp` next to an active one in the same collection fails with a 409 in Claude Managed Agents (beta). A second active secret named `NOTION_API_KEY` meets the same response. Both cases break the unique-key rule of a vault, the set of credentials associated with one end user: `mcp_server_url` (for MCP credentials) and `secret_name` (for environment variable credentials) must each be unique among that vault's active credentials. The total is capped as well, at 20 credentials per vault.